**Replaying the Amodei discussion from San Francisco**

Anyone who wants to hear Dario Amodei and Daniela Amodei in a discussion moderated by Ami Vora can watch the recording on claude.com. It was captured at Code w/ Claude 2026 San Francisco, alongside keynotes, demos and other conversations with the teams behind Claude that are also ready to replay. On the site, the session appears under the title "A conversation with Dario Amodei & Daniela Amodei."